The team behind a flaky-test triage bot wants a panel where shell commands appear character by character, followed by test output scrolling past. They turned on live previews for their Claude Managed Agents session, and only the agent's prose commentary arrives incrementally.

That is the full scope of the feature. Live previews (`event_start` and `event_delta` events, requested with `event_deltas[]`) cover assistant text on the thread that the connection is reading. Tool use, tool results and MCP results are never previewed, so a command or its output cannot be rendered piece by piece this way.

Activity on any other thread is excluded from that connection too. The session-level stream previews only the primary thread. If the bot hands log analysis to a subagent, its text can be watched by opening `GET /v1/sessions/{sid}/threads/{tid}/stream` with `event_deltas[]`, running one accumulator per connection.